# Troubleshooting: Terraform apply failures for customer-owned storage on Google Cloud

These entries apply to Enterprise Frontier Safeguards (beta) customer-owned storage, where the Terraform file `customer-bucket-setup-gcs.tf` from the Claude Console creates a Cloud Storage bucket, its encryption key, and Anthropic's access. A storage destination is the Console's record of that bucket, and the Admin API calls the same record an External Storage.

**A new project refuses a grant or the bucket.** Give it 10 minutes and run the apply again.

**A grant to an Anthropic account or to Cloud Storage is refused.** Allow those accounts first, then reapply.

**An organization policy blocks the key or the bucket.** Check your other policies before the next apply.

**"Instance cannot be destroyed." or "organization_id differs from the value that Terraform's state keeps".** Rerun with the values you passed on the first apply. The exception is a first apply whose `organization_id` was wrong. In that case, leave everything untouched and contact your Anthropic account team.

**A grant "is tainted, so must be replaced."** Do not apply this plan. Look for the grant in Google Cloud. If it is there, run `terraform untaint` with the grant's address. If it is missing, run `terraform state rm` with the address and apply again.

**The bucket's name is already taken.** Delete the storage destination, choose a different name, and repeat the bucket creation and test in a new empty folder. The key and roles from the first apply remain in your project.

**Test setup or the activate request reports that another organization has used this bucket.** The remedy is the same: delete the destination, then restart with a new bucket name and a new empty folder. Here the first apply's bucket also stays in place, along with its key and roles.

**Any other failure.** Apply again from the same folder with the same values.